# Decision guide: where to run Claude Code when the work involves PHI

This guide applies to a Claude Enterprise organization with the HIPAA configuration applied, which is the organization setting that brings Claude Code (local mode) and Cowork (local mode) under the Business Associate Agreement (BAA) with Anthropic. Each way of running Claude Code raises two separate questions: can members use it, and does the BAA cover it? A yes to the first doesn't imply a yes to the second. Protected health information (PHI) belongs only in a feature marked Covered.

| Way of running Claude Code | Can members use it? | Covered? |
|---|---|---|
| Terminal | Yes, if the seat includes Claude Code | Yes, on two conditions |
| Code tab of Claude Desktop | After an Owner turns on Desktop in Organization settings > Claude Code | Yes |
| VS Code or JetBrains extension | Yes | No |
| Amazon Bedrock, Google Cloud's Agent Platform, or Microsoft Foundry | Yes | No |

**Choose the terminal** when both conditions hold: the member is signed in with a Claude Enterprise account, and Claude Code connects directly to Anthropic and not through a cloud provider or gateway.

**Choose the Code tab** when working in Claude Desktop, once an Owner has enabled it.

**Keep PHI out of the extensions.** Their sessions get the HIPAA configuration and run on the member's computer, but Claude Code (local mode) consists of the terminal and the Code tab only.

**Keep PHI out of cloud provider sessions.** A session through Bedrock, Agent Platform or Foundry runs without the HIPAA configuration, and coverage of Claude Code (local mode) depends on a direct connection to Anthropic.